**Four mistakes to avoid when sending a pause request to a self-hosted Claude Managed Agents server**

**1. Searching for an SDK method.** The SDK has no method for pausing an agent, and the `ant` CLI has none either. The pause is an HTTP request, sent from a terminal that points at your own server:

```bash
curl "$ANTHROPIC_BASE_URL/v1/agents/agent_local_011CYm1BLqPXpQRk5khsSXrs/pause" \
  -sS \
  --fail-with-body \
  -X POST \
  -H "x-api-key: $ANTHROPIC_API_KEY" \
  -H "anthropic-version: 2026-10-21" \
  -H "anthropic-beta: managed-agents-2026-04-01"
```

Replace the agent ID with your own. The call ends the sandboxes of the agent's sessions, including idle ones, and unpausing later doesn't recover files outside a `/workspace` volume.

**2. Assuming the server API key always works.** The example puts the server API key in `x-api-key` because a server has no single sign-on by default. The key is also the fallback when you can't get a token. On a server with single sign-on, however, the settings can refuse the key.

**3. Switching to a token halfway.** A single sign-on token needs three changes: unset `ANTHROPIC_API_KEY`, set `ANTHROPIC_AUTH_TOKEN` to the token, and send this header in place of `x-api-key`:

```bash
-H "Authorization: Bearer $ANTHROPIC_AUTH_TOKEN"
```

The replacement applies to the pause request and to the requests that follow it. The token has to belong to an administrator or to the agent's creator.

**4. Leaving off the flag that prints the token.** The server's terminal login command prints a token when you add `-print-env`. For the address, give it either the server's `https://` address or a port forward to `127.0.0.1`.